Forward-looking figures on a banker's company profile, namely next-twelve-months (NTM) revenue, EBITDA and EPS, are drawn from FactSet/CapIQ consensus. Bloomberg joins FactSet and CapIQ as a provider for market data such as share price, share count, market cap, net debt, enterprise value (EV) and ownership. The skill that assigns these providers is fsi-strip-profile, found in the investment-banking plugin of Anthropic's GitHub repository anthropics/financial-services.